**My refused request came back without a fallback credit token. Did I break something?**

*First week with the Claude API. Sometimes the token field isn't there at all, and sometimes it's `null`.*

Those are two different situations. An absent field is fixed by sending the `fallback-credit-2026-07-01` beta header on the first request, since fallback credit is a beta feature. A field that is present but `null` has another explanation: most often, the request read nothing from the cache. That is the most common cause, though a refusal carries a token only under certain conditions. Either way, when you hold a refusal with no token, you can still retry. Just send the retry without one.